Mei has months of neuroscience analyses in the standalone Claude Science desktop app, which has closed. She wants to keep going on them and show the results to two coauthors on her Team plan.

Claude Science, a beta set of research tools, now lives inside Claude, and what Mei can do depends on her organization's **Chat and Cowork unified** setting.

If the setting is on, she can pick up her work from the standalone app where she left off, and she shares with teammates by sending a link to her analysis.

If the organization keeps it off and uses Claude Science in Cowork only, Mei has to download her files from the standalone app and start a new Cowork task. Sharing is also manual in that setup: she sends her coauthors the files rather than a link.